**We're choosing a model and a cloud for an app that relies on MCP tool images. Which options should we rule out?**

With Claude's MCP connector (beta) and the `mcp-client-2026-11-21` header, the API always omits tool images on:

- Claude Mythos Preview
- Claude 4.7 or earlier models, such as `claude-opus-4-7`
- Microsoft Foundry deployments hosted on Azure

A model like `claude-opus-5-6` outside those deployments can receive images from remote Model Context Protocol tools. Fallback models add a softer risk: the API can omit an image that a tool returns after a fallback model has taken over. In each case a placeholder `text` block replaces the image and the Messages API response continues, so check block types in your code.